**How to start a `/demand-draft` run**

The `/demand-draft` command runs the `demand-draft` skill in the litigation-legal plugin of Anthropic's claude-for-legal repository. Its arguments are `[slug] [--skip-gate] [--version=N]`, where the slug names the demand's folder.

1. **Have the intake in place.** The skill loads three files under `~/.claude/plugins/config/claude-for-legal/litigation-legal/`:

```
demand-letters/[slug]/intake.md
CLAUDE.md
matters/_log.yaml
```

The intake is required, and the skill refuses to proceed without it. `CLAUDE.md` supplies house style and demand-letter practice, including seed-doc paths, insurance-tender timing and the materiality threshold for matter creation. The log is checked for related matters with the same counterparty so that a cross-link can be offered.

2. **Resolve an unfinished strategic block.** That block of the intake covers leverage, BATNA, tone and privilege filters. When the intake shows `strategic_block: skipped` or `partial`, the skill prompts you before the pre-draft gate. You can pause and finish it with `/demand-intake [slug] --resume-strategic`, or proceed anyway. Proceeding yields generic strategic sections, with `[SME VERIFY: [specific question]]` inline wherever a section depends on a skipped question.

3. **Choose flags if needed.** `--version=N` drafts the letter as `draft-vN.docx`; without it, the next version number is used. `--skip-gate` bypasses the pre-draft checklist. Its use is logged, and it is meant only for cases where the checklist was run separately and documented.

4. **Work through the pre-draft gate.** This checklist runs before any drafting and has seven items: privilege filter, admission risk, accord-and-satisfaction, settlement-communication posture, privilege waiver scan, tone posture and factual accuracy. Claude is told to stop if you don't engage and to continue only after you have engaged with each item.